**Stretching a budget scenario across time in Claude chat**

After Claude has drawn budget scenarios in chat, a user can ask it to redraw one of them across more than one year. An example is: "What if the grant doesn't drop all at once? Say we lose half in year one and the rest in year two. Redraw Scenario A across two years and tell me if that changes the read." A taper, meaning a loss that arrives in stages, looks different from a one-time cut and can change the read on what is survivable.